# Troubleshooting Claude Code: messages from another session never reach Claude

**Symptom.** One Claude Code session sends a `SendMessage` message to another. The receiving session shows only a notice, or Claude never gets the message.

**Background.** The receiving session's `crossSessionInbound` setting controls this. `"hold"` produces a notice and withholds the message, `"refuse"` throws the message away, and `"accept"` hands it to Claude. When the key is unset, Claude Code decides message by message.

**Cause 1: a project file is stricter than you expected.** The key is valid in user, project, local, and managed settings, so check all four. A project's files are allowed to block more messages than the managed, `--settings`, or user value, and they can never block fewer. A `hold` or `refuse` in `.claude/settings.local.json` deserves a close look, because a stricter value in that file wins even against managed settings and the `--settings` flag.

**Cause 2: the value is misspelled.** Consider this entry:

```json
{
  "crossSessionInbound": "acept"
}
```

Claude Code warns about a value it doesn't recognize, and the handling depends on where the value sits:

* In a user, project, local, or `--settings` file, it counts as a `hold` in that file. Messages are still refused if your other settings add up to `refuse`.
* In managed settings, which your organization deploys, it counts as `refuse`.

**Fix.** For a typo in a user, project, local, or `--settings` file, correct the value or delete it, and the hold clears. A typo in managed settings keeps refusing messages until an administrator repairs it.